A finance analyst building a spreadsheet of machine effectiveness has no standard times for the parts, and wonders how much harm it does to enter 1.0 for the unknown speed factor. The OEE reference of the Claude for Manufacturing daily-production-report skill works through a hypothetical plant with no routing standards, whose performance is therefore unknown:

```
Availability 0.78 × Performance [unknown as 1.0] × Quality 0.96 = 75%
```

The reference notes that 75% looks like a decent day, yet it is arithmetic on a value nobody measured. A real performance of 0.71 would have made OEE 53%. The output it asks for instead gives availability 78% and quality 96%, explains that performance can't be computed without routing standards, and says composite OEE is unavailable until those land.